**I administer Claude Code for our company. Last time I tried a `skillOverrides` entry under `checkup`, the alias for `/doctor`, nothing happened. Are aliases simply unsupported?**

They were before v2.1.260, when Claude Code didn't apply an alias entry to the skill in any settings source. From that version on, an entry under a bundled skill's alias applies to the skill behind it when the entry sits in managed settings or in a file passed with the `--settings` flag.

Two limits apply. An alias entry can only tighten a skill's visibility and can never make the skill more visible. And if managed settings also contain an entry under the skill's own name, such as `doctor`, that entry takes precedence.